Picture a research helper that should run only a few searches, skip one unreliable site and favor results for California. In the Claude Messages API, all three wishes go into the web search tool definition, next to its versioned `type` and its `"name": "web_search"`:

```json
{
  "type": "web_search_20250305",
  "name": "web_search",
  "max_uses": 3,
  "blocked_domains": ["untrustedsource.com"],
  "user_location": {"type": "approximate", "region": "California"}
}
```

The cap is `max_uses`, the exclusion is `blocked_domains`, and the localization is `user_location`; each one is optional. To accept results only from chosen sites, use `allowed_domains` in place of `blocked_domains`, never both at once.